**Opus 4.6 with 1M context: plan coverage**

Opus 4.6 with 1M context, the `[1m]` variant that gives the model a 1 million token context window in Claude Code, is included with the subscription on Max, Ultra, Team, and Enterprise plans. On Team, that covers both Team Standard and Team Premium seats. The Pro plan is the exception among subscriptions: there, the variant requires usage credits.